**"Not eligible" attaches to what path, exactly?**

*Someone told me MCP tunnels are marked not eligible for a couple of data handling programs. I think in routes, not feature names. What's the URL path?*

The path is `/v1/tunnels`. That is the applicable endpoint for the data handling status of MCP tunnels on Claude Platform, and it is the only one named. It is not eligible for zero data retention (ZDR), and it is not eligible for HIPAA.

MCP tunnels link a workspace to Model Context Protocol (MCP) servers running privately in your network, and they are in research preview on all models. To see where data flows and which subprocessor is involved, consult the Security model part of the MCP tunnels on Claude Platform page; Cloudflare is a subprocessor for this research preview.